Seven Google-named tools appear in a set of 24 offered by one Claude marketplace plugin. The group runs alphabetically from `google_ads_keyword_suggestions` and `google_ai_mode` through `google_knowledge_graph`, `google_people_also_ask`, `google_serp` and `google_trends`, ending with `google_url_inspection`. All seven are found on the claude.com listing of Botify MCP, the plugin tagged "AI search visibility, from insight to action".